A templating script generates Anthropic settings files for a fleet of library-catalog search kiosks. Its author notices that files produced by the Claude SDK begin with a version entry and wonders whether to emit a number, a string, or nothing.

Both files of a Claude Platform profile (a named configuration read by the SDK and the `ant` CLI) carry a top-level `version` field: the config file at `<config_dir>/configs/<profile>.json` and the credentials file at `<config_dir>/credentials/<profile>.json`. The value is a string in `major.minor` format, so it goes in quotes:

```json
"version": "1.0"
```

The SDK writes this field automatically in the files it produces. For configs authored by hand or by his template, the field may be left out, in which case the SDK treats the file as the current version.